# Design note: how the task virtual machine gets security updates

In Claude Desktop on third-party (3P), the shell commands of tasks run inside a virtual machine, and that machine has an operating system of its own to keep patched. It looks for security updates roughly once a day, as long as it is running.

**Hosts follow the processor architecture.** On x64 devices, the checks go to `archive.ubuntu.com` and `security.ubuntu.com`. On Arm devices, a group that includes Macs with Apple silicon, they go to `ports.ubuntu.com`. All three use HTTPS on port 443.

**The traffic takes a direct path.** These requests leave straight from the device and ignore the configured proxy. The `allowedEgressHosts` key, which controls what the agent's web-fetch and shell tools can reach, doesn't restrict them. Allowing or blocking them is therefore a matter for the firewall.

**Blocking delays patches but doesn't break tasks.** With the Ubuntu hosts blocked, tasks keep working. The virtual machine's operating system then changes only when an update of Claude Desktop includes a new version of the virtual machine.

**Older releases need different rules.** A fleet with mixed versions has to account for two thresholds:

| Claude Desktop version | Difference |
| - | - |
| Before 19.9903.0 | The three Ubuntu hosts are reached over HTTP on port 80 |
| Before 19.28495.1 | The machine also checks `deb.nodesource.com`, over HTTPS on port 443, for the Node.js package list |

A device older than 19.9903.0 falls under both rows, so it uses port 80 for Ubuntu and port 443 for `deb.nodesource.com`.